A cut of 83% to 86% on a small triage agent, and a division of cost by 4.8 to 7.2 on a research agent: both results come from Anthropic's tests of a single Claude API feature. The savings carried no quality penalty, and latency improved as well. The feature is prompt caching, which reuses context that repeats from one request to the next, and it is the lever to switch on before any other on the Claude Platform.